A release manager hosts a plugin marketplace on her company's own server and allows it in a third-party (3P) deployment of Claude Desktop. One entry is marked automatic but has no commit SHA, and the plugin isn't ready for staff. She is preparing for the December 2026 update.

Claude Desktop v19.9903.0 (2026-12-10) changed the 3P setting `allowedPluginMarketplaces` in a way that affected that entry. Automatic entries on an organization's own server, and those for four of Anthropic's marketplaces, began installing without a commit SHA and following the newest version.

To keep one off, administrators had to set `installationPreference` to `available` before computers updated. The release manager makes that change on the unfinished entry ahead of the update. She leaves the other automatic entries alone, knowing that they will install and follow the newest version.